**The `sampling` client capability in MCP 2026-07-28 (deprecated)**

`sampling` is an optional field of `ClientCapabilities`, the interface that lists what a client may support in the Model Context Protocol (MCP) schema, version 2026-07-28. It is present if the client supports sampling from an LLM, and it has two optional sub-fields, `context` and `tools`. Minimum baseline support uses neither:

```json
{ "sampling": {} }
```

As of protocol version 2026-07-28 the field is deprecated (SEP-2577), and it stays in the specification for at least twelve months.